**Is turning off "Public projects" in Claude reversible?**

*We want to disable public projects for a week while we reorganize our Claude Team workspace. When we re-enable sharing, everything goes back to how it was, doesn't it?*

It doesn't. On Team and Enterprise plans, turning off **Public projects** for the organization converts existing public projects (classic projects open to everyone in the organization) to private. Anyone who could get into a project only because it was public loses that access.

Turning sharing back on later leaves those projects private. Even a one-week pause therefore has a lasting effect on every project that was public at the time. Switching off **Share projects** also switches off **Public projects**, so weigh that setting the same way.